A founder being interviewed by the `launch-your-agent` Claude Code skill should see only officially grounded examples in the interview menu. Ideas that the project came up with itself are kept out of that menu and stored in the other-ideas backlog, §5 of the skill's examples bank, `examples-bank.md`. The CLAUDE.md file in the anthropics/launch-your-agent repository records this split as the skill's sourcing rule for examples.